# Memo: Claude in retail and commercial banking and in insurance

**Subject:** What Anthropic's guide "Claude for the financial industry" says about these two sectors, and how to choose a first pilot job

Retail and commercial banking teams, the guide says, spend the majority of their time on documents that follow standard formats. Anthropic states that Claude can reduce turnaround times for underwriting and improve coverage ratios. It names three illustrative uses: branch P&L (profit and loss) reporting, lookup of branch policies and procedures for frontline staff, and deal origination pitches.

Insurance is described differently. The work sits across a mix of structured data and unstructured documents, and much of it is in regulated filings. Here Anthropic's claim concerns accuracy: Claude can improve it across the books, from filing accuracy to effective tax rates and recon (reconciliation) error rates. The three illustrative uses are actuarial workbook review, regulatory filing slides prep, and scenario and liability modeling.

Neither list is meant to be exhaustive.

For a first pilot, the guide's Claude adoption roadmap recommends document-heavy work with a standard shape. Back-office work of this kind could be a KYC (know your customer) file review, a regulatory filing or a claims summary. On the front-office side, it might be the first draft of a credit memo, a research note or a pitch book section. The roadmap says to avoid piloting Claude on work that is novel or high-stakes.